Passing a limit of 20 to a batch listing in Go means wrapping the number in a helper call and placing it in the listing's params struct. The listing concerns Claude's Message Batches API, where Messages API requests are processed asynchronously. In the Claude Go SDK the helper is `anthropic.Int`, the field is `Limit`, and the struct holding that field is `anthropic.MessageBatchListParams`.

```go
iter := client.Messages.Batches.ListAutoPaging(ctx, anthropic.MessageBatchListParams{
    Limit: anthropic.Int(20),
})
```